**Q: Several of us write donor letters and they all sound different. Can Claude learn how our organization actually talks?**

That is the job of the `/org-voice-guide` skill in the Claude for Nonprofits plugin for Claude Cowork. A voice guide puts your voice in writing: your style and tone, what you call the people you serve, and how you ask for support. With it, every draft sounds like your organization, whoever writes it. Claude looks for an existing voice guide first. If there isn't one, Claude builds a guide from your existing materials and asks questions to fill in the rest. It also marks which guidelines are its own suggestions, so you can tell those apart.